**New to Claude Code here. I have a change that hits a few packages in our monorepo. Do I just describe it and let Claude start editing?**

Have Claude plan first. Claude Code has a plan mode, in which Claude writes its plan to a file, and for a cross-package change you should use it before any editing begins. The file matters because this kind of work can make for a long session, and a long session compacts its context along the way. Claude Code puts the plan file back into context after every compaction. Suppose you are updating a shared type and all its call sites: describe the whole change in plan mode, get the plan written, and then move on to the edits in that same session.